**When a lazy import is acceptable in anthropic-sdk-python**

Keeping an optional or host-only dependency out of `import anthropic` is an example of a reason to import lazily instead of at the top of a module, and whatever the reason is, a comment has to state it. Otherwise imports sit at the top. Within `src/anthropic` they are also relative: `from ..._models import BaseModel` is the required form, and `from anthropic... import` is ruled out. Both conventions come from CLAUDE.md, the contributor guide in the repository of Anthropic's Python SDK, anthropics/anthropic-sdk-python.